Availability of OpenAI SDK compatibility extends to every Claude model. The feature is offered on the Claude API through the Messages API, and its status is stable. Anthropic intends it primarily for testing and comparing model capabilities, and it is not considered a long-term or production-ready solution for most use cases. In Python, the `model` argument takes a Claude model name:

```python
import os

from openai import OpenAI

client = OpenAI(
    api_key=os.environ.get("ANTHROPIC_API_KEY"),
    base_url="https://api.anthropic.com/v1/",
)

response = client.chat.completions.create(
    model="claude-sonnet-4-6",
    messages=[{"role": "user", "content": "Who are you?"}],
)
```